"Any file type" is the scope of file support in Claude Managed Agents (beta). Five categories are named for what an agent can work with in its sandbox: source code, data files, documents, archives and binary files. They illustrate the range and do not act as an exhaustive allowlist. A file whose extension is absent from those examples is still one that the agent can work with.